# Troubleshooting: 400 errors when updating a Managed Agents agent on Amazon Bedrock

**Symptom.** A request to the beta Update Agent endpoint for Claude Managed Agents on Amazon Bedrock fails with a 400 error. Check the `model`, `tools` and `multiagent` fields, since each has values that Amazon Bedrock refuses.

**Cause 1: the model identifier has the wrong form.** Three kinds of `model` value are rejected:

- a Claude model name, such as `claude-sonnet-5-5`
- an ID without a geography prefix, such as `anthropic.claude-sonnet-5-5`
- an inference profile ARN

*Fix:* send an inference profile ID. Its prefix, for example `us.`, `eu.` or `global.`, decides where the model runs. Both of these forms are accepted:

```json
{"model": "us.anthropic.claude-sonnet-5-5"}
```

```json
{"model": {"id": "us.anthropic.claude-sonnet-5-5"}}
```

**Cause 2: a web tool is named.** Amazon Bedrock does not support `web_fetch` or `web_search`. Any `configs` entry inside `tools` that names one of them causes the 400.

*Fix:* remove those entries and resend. Because `tools` is a full replacement, the corrected array has to list every tool configuration that the agent should keep, up to the maximum of 256. An empty array or null clears the tools altogether, and omitting the field leaves them untouched.

**Cause 3: an unsupported multiagent type.** The `multiagent` field holds the multiagent orchestration configuration. On Amazon Bedrock, `coordinator` is the only supported type, and every other type fails.

*Fix:* use the `coordinator` type, or leave `multiagent` out to keep the present configuration. A value that is sent replaces the old configuration in full, and null removes it.